Consider a response in which Claude asks for a quick lookup and also asks to pause for tests that are still running. If the application sat on the pause request until the tests ended, the lookup's first result would be delayed with it. Anthropic's example Python loop for async tools on the Claude Messages API avoids that by replying to all the calls immediately. This is its rule for any response that combines the `wait` tool with a different tool.